**Administrator's checklist for Claude Code 2.1.274 (September 17, 2026)**

- [ ] **Check MCP defaults on cloud-provider installs.** Bedrock, Vertex, Foundry and telemetry-disabled installs switched by default to the v2 MCP client and to MCP 2026-07-28 negotiation with direct HTTP servers, matching what other installs already did. Test direct HTTP servers. An install can opt out with `MCP_SDK_GENERATION=v1` or `MCP_PROTOCOL_NEGOTIATION=legacy`.

- [ ] **Collect the new managed-settings event.** The OpenTelemetry event `claude_code.managed_settings_resolved` was added to report managed-settings sources and policy helper state. Redacted settings and digests are included when `OTEL_LOG_MANAGED_SETTINGS=1` is set.

- [ ] **Update trace queries.** The `claude_code.llm_request` span received an `effort` attribute to match the `api_request` event.

- [ ] **Update tooling that reads raw API bodies.** Output from `OTEL_LOG_RAW_API_BODIES=file:<dir>` gained `index.jsonl`, and the `request_body_id` and `message.id` event attributes were added. They tie a response to its request file and its transcript message.

- [ ] **Watch the Claude apps gateway for the new load warning.** It appears when one replica has more requests open than the 256 it sends upstream at once. A startup log line showing that limit was added alongside it.

- [ ] **Choose guest handling when adding to Claude Tag.** In Claude Tag admin settings, the Add channel and Add workspace forms gained a Guests setting. Owners can select Inherit, Allow, Channel only or Restrict up front, on the form itself.